**`partial_key_hint` and `key_type`**

`partial_key_hint` and `key_type` are two fields in the example response of the Claude API's beta Revoke API Key endpoint, `POST /v1/organizations/api_keys/{api_key_id}/revoke`, which turns a key off for good. In that example, `partial_key_hint` identifies the key in shortened form, with an ellipsis in the middle, and `key_type` has the value `"user"`. The two fields appear like this:

```json
{
  "key_type": "user",
  "partial_key_hint": "sk-ant-api03-R2D...igAA"
}
```